A person added to a Claude Team or Enterprise organization after November 9, 2026 at 10:00 am PT gets no Fable limit resets (restorations of spent Fable usage), even if the organization was already paying; both the membership and the organization's billing must predate that time. Individual accounts likewise need paid billing set up beforehand. Free trials started earlier aren't shut out, since their resets arrive on conversion to paid, and a self-serve Team trial is treated as paid already. That time is the billing cutoff for the Claude Fable 5.2 launch resets.